Researching an organization, comparing how companies perform and spotting emerging trends are the tasks that one Claude marketplace listing says it supports, by supplying company data, market signals and forward-looking predictions. That listing comes from Crunchbase, and the product is called Crunchbase MCP. Its stated role is to carry private market data and predictive signals into AI tools and agents. The page for it sits at claude.com/marketplace/plugins/crunchbase-mcp.